Where the data lives decides how a Claude Files API upload is built in Rust. If the report is stored on disk, the Anthropic Rust SDK needs only its path, and the constructor is `Upload::from_path("report.pdf")`. If the program is already holding the report's contents in a variable such as `bytes`, it passes that data and a name to `Upload::from_bytes(bytes, "report.pdf")`. Setting the media type does not depend on this choice: both routes use an identical `.content_type("application/pdf")` call for a PDF. The disk version looks like this:

```rust
let upload = Upload::from_path("report.pdf").await?.content_type("application/pdf");
```